A ferry operator's crew-roster assistant in Claude Enterprise depends on an MCP tunnel installed on several Docker Compose hosts. On the last host, the credential swap won't complete, and the logs of the newly started container say `at capacity`.

Switching to a new connect token on Docker Compose briefly runs a second tunnel client, so the tunnel must be below its tunnel client limit. The old client keeps serving while the developer recovers in the same shell, where `$NEW` identifies the second client:

1. Read `docker logs "$NEW"`, then run `docker rm -f "$NEW"`.
2. If the cause can't be corrected immediately, store the old token in `data/connect-token` again with the **Store the new token** command. The old client reads that file if it restarts.
3. Follow the "The tunnel is at capacity" guidance.
4. Repeat the switch from **Store the new token**.